Marta is building a chat assistant for a furniture warehouse. Staff keep asking it about current stock levels, and she wants it to look those numbers up and place restock orders itself.

The Model Context Protocol (MCP) fits this need. Her assistant becomes the MCP host, the AI application that manages connections, and the stock system is exposed through an MCP server, a program that offers tools. When the language model decides during a conversation to use a tool, the application does four things. It intercepts the tool call, routes it to the appropriate MCP server, executes it, and returns the results to the model as part of the conversation flow. Through this loop the model gets real-time data, such as today's stock count, and can perform actions in the external world, such as placing the order.